`CLAUDE_CODE_STARTUP_FAILURE_RESULTS` controls how completely the TypeScript Agent SDK reports startup failures as result messages. Setting it to `1` in the `env` option makes the startup failure result arrive for every `SDKStartupFailureReason` value, the type behind the `startup_failure_reason` field (Agent SDK v0.3.274 or later) that says why Claude Code refused to start. With the variable unset, the result still arrives for some values only, so check stderr and the exit code to detect a startup failure.